`policy_attestations` and `programs.efs.status` are the two field names a platform uses to mark a user profile for Enterprise Frontier Safeguards (EFS) and to track the customer's status, and several SDK languages spell them differently:

```text
policy_attestations
  Java, PHP:  policyAttestations
  C#, Go:     PolicyAttestations

programs.efs.status
  C#, Go:     Programs.Efs.Status
```

On a user profile create request, the attestations field goes together with the `platform-efs-attestation-2026-11-05` beta. The status field also covers customers marked for zero data retention (ZDR), since the mark is shared.